A business development rep has a list of companies her team has never worked with, and she wants to see their scores and community activity before she starts calling. She is unsure whether that information exists for them.

According to the Prospector usage guide in the Common Room plugin, part of the anthropics/knowledge-work-plugins repository, it depends on the object type. Net-new companies are `ProspectorCompany` records, and their available fields are company name, domain, size, industry, capital raised, revenue and location. Accounts already in the Common Room workspace are `Organization` records, and these expose everything: signals, scores, CRM data, RoomieAI and community activity. RoomieAI is one of Common Room's research sources. Scores and community activity belong to `Organization` records, so for her net-new list she has the seven company fields to work with.